Is a full-HD video frame too big for Claude? A subtitle-placement tool needs to know, because it asks where on-screen text sits and wants frames refused if they would be shrunk.

With `"transformations": {"oversized_image": "error"}` on the image block of a Messages request, the answer depends on the model's resolution tier. A 1920×1080 frame fits the high-resolution tier, whose limits are 2,576 px per edge and 4,784 visual tokens (one token covers a 28×28 pixel patch). A standard-tier model allows 1,568 px and 1,568 tokens. It would downsize the frame to 1456×819, so the request fails with a 400 `invalid_request_error`.

The check considers the limits of every model the request names. When a standard-tier model is among them, scale the frame to at most 1456×819 before sending it.